Mei is a QA analyst who doesn't touch workflow files. Her team told her that she can ask Claude about bugs on GitHub, so she commented "@claude why does the date picker fail on leap years?" on issue #212. Now she has no idea where to look for the answer and keeps checking other pages of the repository.

The answer arrives where she asked. Her repository uses Claude Code GitHub Actions, which her team runs through Microsoft Foundry with a workflow that responds to `@claude` mentions. When someone mentions `@claude` in an issue or pull request comment, Claude replies in a comment on that same issue or pull request. Mei should return to issue #212. Had she asked on a pull request, the reply would be posted there. While she waits, she can watch the run in the repository's Actions tab. Amazon Bedrock and Google Cloud's Agent Platform setups behave the same way.